**An output cap that fit the old summaries**

A `max_tokens` value that was adequate on Claude Opus 5.5 may be too small on Claude Opus 5.6, and the API might return no error to say so. The symptom is a summary that stops short or never appears, because the newer model's summaries run longer. Allow extra room in `max_tokens` (named `maxTokens` in Java and PHP, `MaxTokens` in C# and Go) when using the beta feature that generates them, compaction.